`tar` copies of a session's `/workspace` on a self-hosted Claude Managed Agents server call for three follow-up steps. First, confirm that the copy printed no error. Second, run `tar -tf` on the archive and check that the files you expect are in the listing. Third, unpack the archive in an empty folder. These steps apply whether the files came from the running container or pod or from a read-only mount of the volume.